**Each `agent.message` is one small slice of text as the model generates it, right? I'm estimating time to first visible output for Claude Managed Agents.**

No, and that changes your estimate. On the Claude Managed Agents session event stream (beta), `agent.message` events are buffered. Each one is emitted only after the model request that produced it has completed, so a UI built on `agent.message` alone shows none of that request's text until the request is done. The mechanism for rendering response text while the model is still generating it is separate: event delta previews. Use those previews when users should see partial text, and rely on `agent.message` when receiving the text after each model request completes is enough.